**Core fields of Claude Code's `system/api_retry` event**

The `system/api_retry` event, which Claude Code emits in `stream-json` output before retrying a failed API request, includes these fields:

- `attempt`: the current attempt number, an integer starting at 1
- `max_retries`: total retries permitted for this failure's cause
- `retry_delay_ms`: milliseconds until the next attempt
- `error_status`: HTTP status code of the failed attempt, or `null` if that attempt got no HTTP response from the API
- `uuid`: unique event identifier
- `session_id`: the session the event belongs to